**After I hit "Add to memory" in Claude, does my pasted export get saved as one big block of text? How do I check what it kept?**

It gets broken down. On Claude's legacy memory experience, the one with Memory under Settings > Capabilities or a "Generate memory from chat history" setting, Claude reads the text exported from your previous AI provider, extracts the key information and stores it as individual memory edits. Click "Manage edits" to review them. That review is worth doing, since memory imports are experimental and Claude may not always incorporate imported memories successfully. Users on the new memory experience see slightly different wording: the results are called memory entries and are reviewed in the memory panel.